A week into using her automated error report, Ingrid edits the agent's files and wonders how to make tomorrow's scheduled run use the changes. In the Sentry triage quickstart for Claude Managed Agents (`anthropics/claude-quickstarts`), a deployment pins an agent version, so the deployment has to be pointed at the new one. Re-running `./agents/setup.sh` handles both parts: it publishes file edits as a new agent version and re-pins the deployment through `deploy.py`. The script applies resource files with the `ant` CLI, using `ant apply --yes agents environments vaults`. If `ant apply` prints `refusing to apply`, the quickstart's `CLAUDE.md` tells Claude to show the user the reason before reaching for `--force`, so Ingrid sees why the command stopped before anything is forced.